**Listing MCP resources, optionally for one server**

An agent built with the Python Agent SDK can enumerate the resources that MCP servers provide, and it can narrow that listing to a single server by name. The narrowing is done through an optional input called `server`, which holds a string or `None`. The tool that performs the listing is named `ListMcpResourcesTool`, not `ListMcpResources`.

```python
# Input of ListMcpResourcesTool
{"server": str | None}
```